`clear_at_least` sets the minimum amount that a Claude API context editing pass must remove. Context editing clears old tool uses or thinking, and each pass rewrites the cached conversation, so a small clear may not repay its cache write; with this parameter set, such a clear is skipped. It works alongside two related choices that limit the cache cost: a trigger set high enough that clears stay infrequent, and clearing in a few large batches instead of on every turn.